During code review of a guitar-practice app for iPhone, a senior engineer searches for the part that proves the device's authenticity to Anthropic and renews credentials. She finds nothing and suspects that it was forgotten.

Nothing is missing. The app uses App Attest through the Claude for Foundation Models Swift package (beta, requires the OS 27 betas), and the package does this work itself. The first time the app uses Claude on a device, three things happen:

1. The app requests a challenge from Anthropic.
2. It attests the device with Apple's `DCAppAttestService`.
3. It exchanges the verified attestation for an access token to the Claude API.

The package runs that flow automatically and requests new tokens as old ones expire, so the developer writes no attestation code.